**Setting up machine identities needs a token, not a key**

Defining a service account for CI, adding it to a workspace, or registering a federation issuer and its rules are tasks where the Anthropic Terraform provider can't use an Admin API key, even though that key manages workspaces. A Developer API key scoped to a workspace fails here too. The same holds for federation rule workspaces (`anthropic_federation_rule_workspace`). On the Claude API, all of these require a token with the OAuth scope `org:admin`, obtained through a federation rule with that scope or a login with `--scope org:admin`.